Brides and grooms who write to a wedding registry site complain that replies take too long. The developer finds the cause in her Claude ticket router, which checks the help desk for new tickets only occasionally. She shortens the interval drastically, and now the logs show request after request returning no new tickets.

Both symptoms belong to the pull-based approach, in which code fetches the latest tickets on a schedule and routes them at pull time. Pull is easier to implement than the push-based approach, but its frequency cuts both ways. Set too low, routing might be overly slow. Set too high, the code might make unnecessary calls to the support ticket system.

She can look for a frequency between those extremes. If the help desk's APIs allow it, she can also move to push, where webhook events trigger her service through a public endpoint.